**`fallback_message` in `usage.iterations`**

A `fallback_message` entry in a response's `usage.iterations` shows that a fallback model wrote the response. Server-side fallback works with message threads (beta) on the Claude API, but a thread keeps one model, so such a turn isn't stored. On seeing the entry, the SDK thread helper keeps the response in its conversation. Its next turn sends the full conversation in a new create request directly, with no wait for a 404 error. The `model` and `fallbacks` values on that request are the ones you set.